**I want a "working…" spinner in my UI for a managed agent. Which stream events should switch it on and off?**

For a simple turn in Claude Managed Agents (beta `managed-agents-2026-04-01`), start the spinner on `session.status_running`, render the `agent.message` output that follows, and stop on `session.status_idle`:

```
event: session.status_running
data: {"type":"session.status_running","id":"sevt_...","processed_at":"..."}

event: agent.message
data: {"type":"agent.message","id":"sevt_...","content":[{"type":"text","text":"I'll review..."}],"processed_at":"..."}

event: session.status_idle
data: {"type":"session.status_idle","id":"sevt_...","stop_reason":{"type":"end_turn"},"processed_at":"..."}
```

The closing event's `stop_reason` is an object, and here its `type` is `end_turn`. Give `requires_action` a separate UI state: the agent is not finished then, and the session is waiting for your client to confirm a paused tool call or provide a custom tool result.